Some work is best guided one reply at a time, and other work is best handed off whole. Anthropic offers a mode for each, with the same Claude behind both. Steering a conversation from one turn to the next is what Claude Chat is for. Stating a goal, letting Claude do the job across one's files and tools, and returning to find the result finished is the delegation style, and its name is Claude Cowork.